# Following the count from 482 problems to Claude Fable 5.2's 463 attempts

Anthropic's SWE-bench Pro results for Claude Fable 5.2 depend on which problems were kept and which attempts were scored as failures. Tracing both shows what the comparison with other Claude models supports.

**Step 1: begin at 482.** This is the subset of the benchmark selected for compatibility with Anthropic's evaluation harness.

**Step 2: subtract four.** One version of the benchmark grades in containers that reach only internal package mirrors. It drops a problem whose test needs a live website, and three reference solutions fail there. 482 − 4 = 478.

**Step 3: subtract fifteen.** Claude Fable 5.2 ran on a version whose grading containers have no network at all. The reference solution fails in that condition on 15 of the 478. 478 − 15 = 463.

**Step 4: account for unfinished attempts.** In the run at `high` effort, the cap of 16,384 tokens per turn cut off 8 of the 463 attempts; the `low` run had no cut-offs. A ninth `high` attempt ended when a safety monitor in the evaluation environment stopped it. All nine count as failures, even though the work that the ninth had done by then passed the tests. Without that one attempt, the `high` score would be 96.5%.

**Step 5: line up the other models.** The Claude Opus 5.5 figures in these comparisons are not new runs. They are its two `medium` runs, two `high` runs and single `xhigh` run, counted again over the 463 problems.

**Step 6: note what still differs.** Claude Opus 5.5 and Claude Fable 5.1 were graded with network access, and Claude Fable 5.2 was graded without it. The comparison matches the problems, but the grading setup is unmatched.